Priya, a backend developer, opened a GitHub pull request before lunch and came back to find the failing test untouched by the Claude helper that her team relies on. She is about to start changing settings at random.

The helper is PR Steward, a Claude Code feature, and troubleshooting it starts on the pull request itself. Priya should first look for a comment from PR Steward and match its wording to the fix. For example, `PR Steward didn't start: only someone with write access` means that a person with write access must comment `@claude steward` or add the `claude-pr-steward-watching` label.

Some causes leave nothing on the pull request. If there is no comment, she checks them one by one: her own command comment, whether the pull request is a kind that PR Steward skips (such as a draft or a fork), and whether a setting keeps it off.